Hana leads a team choosing a web stack for a new Model Context Protocol (MCP) server. She wants to know how much work each framework needs to send a request to the right handler based on a header instead of the URL.

SEP-2243, the MCP proposal created 2026-02-04 that mirrors fields such as `method` into the `Mcp-Method` header on Streamable HTTP, compares five frameworks for header-based routing:

- Flask (Python) requires middleware or decorators to extract headers before routing.
- Django (Python) requires custom middleware.
- Express (Node.js) reads headers easily via `req.headers` but needs custom routing logic.
- Go (net/http) makes it easy via `r.Header.Get()`.
- ASP.NET Core makes it easy via the `[FromHeader]` attribute.

Hana budgets extra time if the team picks a Python framework. The comparison belongs to a Final SEP kept as a historical record, and the current MCP specification governs actual requirements.